Webex for Claude, the Claude marketplace listing for the Webex Suite MCP, shows that users work with it through plain-language requests. Its meeting examples include "What meetings do I have this week?" and "Summarise my last team meeting." For messaging it offers "Find all my unread messages for today", and for Vidcast videos it gives "Find Vidcast videos about the new product onboarding."